Incognito chat in the Claude app provides a clean slate: the conversation neither uses nor adds to memory, the feature with which Claude remembers projects and preferences. Regular memory and conversation history remain untouched. Anthropic suggests it for sensitive brainstorming, confidential strategy discussions, or a fresh conversation without context from previous chats. One condition matters for people using memory on a Team or Enterprise plan: their standard data retention settings still apply.